# Reference card: Helm values to set when leaving 0.15.0 or earlier (self-hosted Claude Managed Agents)

A Kubernetes deployment of self-hosted Claude Managed Agents has one server values file (`cma-server-values.yaml`) and one or more sandbox values files (such as `cma-values.yaml`). This card covers the values that an upgrade to 0.20.0 needs specifically because the starting release is 0.15.0 or older. Later releases add changes of their own.

| Value | File | Applies when | If skipped |
| --- | --- | --- | --- |
| `earlierNames` | Server | Always | `helm upgrade` requires it |
| Names of the server's Services | Sandbox | `egress.mode: gateway` | `helm upgrade` fails |
| `sandbox.idleTimeout` | Every sandbox file | Agents leave processes running | Idle sandboxes end sooner |
| `egress.mode` | Every sandbox file | Starting from 0.14.0 or earlier | `helm upgrade` requires it |

**`earlierNames`.** The value follows the name of the server's Deployment: `true` for `cma-onprem`, `false` for `cma-server`. It stays in the file for future upgrades. With `true`, commands must use the earlier object names.

**`sandbox.idleTimeout`.** The old default was `30m`. After 0.15.0, an idle sandbox ends after about 5 minutes, and its processes end with it. Writing `30m` keeps the previous timing.

**`egress.mode`.** The old default is preserved by choosing `publicInternet` together with `egress.clusterCIDRs` and `egress.cmaServer`.

One setting has to be removed rather than added. A configuration that still contains `inference.attribution`, or the variable `CMA_INFERENCE__ATTRIBUTION`, prevents the server from starting. Releases after 0.15.0 send session, agent, and environment IDs with every model call to the Claude API.